The manager of a hotel group's guest services desk is tired of a chatbot that answers questions but never finishes a job. A guest's request often lacks details, needs a lookup and ends in an action, and he asks whether software can handle that whole chain.

Anthropic's September 2023 announcement described such a role for Claude through Agents for Amazon Bedrock, a feature then in preview that orchestrates and performs API calls using AWS Lambda functions. According to Anthropic, the feature lets Claude act as an agent in five ways. It understands user requests, breaks complex tasks into multiple steps, carries on conversations to collect additional details, looks up information, and takes actions to fulfill requests. For the manager, the third ability addresses the missing details, the fourth the lookup, and the fifth the final action. Anthropic called this "a more expanded role" for Claude.